**`str_replace_based_edit_tool` is declared without an input schema**

`str_replace_based_edit_tool`, the Claude API text editor tool, is schema-less. An input schema is the description of the parameters a tool accepts, and for other tools the developer writes it. For this tool the schema already lives inside Claude's model, so the request supplies none, and the built-in version can't be modified. On Claude 4 and later models, the definition can be as short as this:

```json
{"type": "text_editor_20250728", "name": "str_replace_based_edit_tool"}
```